**How does a CI or monitoring webhook actually end up in front of Claude in Claude Code?**

It passes through a channel server, an MCP server that Claude Code runs on the same machine and that pushes events into the session. For webhooks, that server listens on a local HTTP port. The external system, such as a CI pipeline or a monitoring tool, sends an HTTP POST to the port, and the server pushes the payload to Claude.

With a webhook channel listening on port 8788, this command simulates a CI failure alert:

```bash
curl -X POST localhost:8788 -d "build failed on main: https://ci.example.com/run/1234"
```

Channels are in research preview, and Team and Enterprise organizations must explicitly enable them.